A workplace designer is assembling a catalog of the wallpaper pictures available for meeting-room displays, including the default ones. The engineer helping him asks whether the defaults need a separate permission. According to the granular OAuth scopes reference in the Zoom plugin for Claude (anthropics/knowledge-work-plugins), one scope, meaning one permission string, covers all of the reading:

```
zoom_rooms:read:background_library_content:admin
```

The reference pairs it with three endpoints: Get Zoom Rooms background image library content, List Zoom Rooms background image library contents, and List default Zoom Rooms background image library contents. The catalog can therefore list the library, list the defaults and fetch individual content with this scope. It appears only with the `:admin` ending. Background folders are read under a separate scope, `zoom_rooms:read:background_library_folder:admin`.